Tasks and workflows that need deep subject matter expertise and domain-specific processes, tools and workflows are, in Anthropic's words of December 12, 2025, "great candidates for closer collaboration with Anthropic." The condition Anthropic gives is that Claude is deployed in an agentic manner on tasks with clear success and failure criteria. Where that holds, a company in any domain or industry can replicate the arrangement Anthropic had with the circuit board maker Diode Computers.